**Where a Claude Code plugin keeps per-project settings**

Hooks, commands and agents that read a plugin's per-project configuration need to know where to find it. The plugin-settings skill from the plugin-dev toolkit (anthropics/claude-plugins-official) places it in the `.claude/` directory directly under the project root, in a file named after the plugin and ending in `.local.md`. A plugin called `my-plugin` would therefore use `.claude/my-plugin.local.md`. In general form, the location is `.claude/plugin-name.local.md`:

```
project-root/
└── .claude/
    └── plugin-name.local.md
```